Mock interviews in a career-coaching app come in rounds: behavioral questions, then a case study, then salary negotiation. The developer knows exactly when each round ends and wants the transcript boiled down at that moment, under the app's own control.

On-demand compaction on the Claude API fits, because the application itself picks the point at which a conversation is summarized. When a round closes, the app sends one request containing the conversation and the `compaction` parameter, set to `{"type": "summarize"}`. Claude returns a summary in place of a reply, packaged as a single `compaction` block. The next round continues from that block, which replaces the summarized messages at the start of `messages`.

The feature is in beta and requires the `compact-2026-09-04` header. The conversation must still fit the model's context window, so the app should compact before outgrowing it.